**Moving our self-hosted Managed Agents workers from the direct Claude API over to AWS. Does the existing environment key come along?**

Leave it behind. Console-generated environment keys don't work against the Claude Platform on AWS endpoint, so a worker that still presents one can't authenticate there. On that platform, self-hosted workers authenticate with IAM/SigV4 (AWS identities and signed requests) or an AWS-Console API key plus the `AnthropicSelfHostedEnvironmentAccess` managed policy.

Watch the similar names during the move. The environment key generated in the Console is the one that fails, and an API key from the AWS Console is the supported kind. Add the credential swap and the managed policy to your migration steps before pointing workers at the AWS endpoint.